# Decision guide: changing how Deal Desk behaves

Deal Desk is the multi-agent M&A research app from Anthropic's Claude Managed Agents workshop. Each goal below maps to a particular mechanism in the starter app.

**The coordinator should delegate to sub-agents.** Run `bin/enable-multiagent.sh`. It adds the sub-agent roster as a new version of the agent, and new sessions get it automatically because they always use the latest version of `ids.agent`.

**A session should read the memory store.** Turn on the Memory toggle when creating it. The `resources` parameter then includes `{ type: "memory_store", memory_store_id: ids.memoryStore, access: "read_only" }`.

**A session needs the data files.** There is nothing to decide, since files are always mounted. Every ID in `ids.files` yields a `resources` entry such as `{ type: "file", file_id, mount_path: "targets/0.csv" }`.

The remaining options are stretch ideas that the starter README proposes beyond its seven TODOs.

**The agent is running and needs new direction.** Send a follow-up `user.message` mid-run and watch the agent incorporate the instruction.

**The work should halt and later continue.** The README notes that `sessions.events.send()` accepts `session.pause` and `session.resume` events.

**The agent should run again on a cadence.** Create a scheduled deployment with `client.beta.deployments.create()` and a cron schedule. A daily portfolio re-evaluation is the README's example.

**Grading is too lenient.** Tighten the outcome rubric in `seed/outcomes/outcome-schema.json`, and the grader becomes pickier.